**Q: Our wrapper from late 2025 sends beta headers for tool search, memory and a few other Claude API tools. Those are all still required, right?**

Many of them are not. As of February 17, 2026, these Claude API features need no beta header:

- web search tool
- programmatic tool calling
- code execution tool
- web fetch tool
- tool search tool
- tool use examples
- memory tool

Fine-grained tool streaming dropped its requirement slightly earlier. Since February 5, 2026, it needs no beta header on any model or platform.

Your wrapper probably reflects the period when some of these were new: programmatic tool calling and the tool search tool both launched in beta on November 24, 2025. Compare the headers you send against this list, and keep any that belong to other features still in beta.